**My JSON parser chokes on streamed tool arguments**

*I figured every tool-argument event in a Claude Messages API stream would be valid JSON, so I parse each as it lands. I keep getting errors on things like ` Francisc`. What's going on?*

Each event holds only a fragment. Tool input streams as `content_block_delta` events whose delta type is `input_json_delta`, and the `partial_json` string inside can be empty or can break off in the middle of a word. One `get_weather` call arrived as these six `partial_json` values:

```text
""
"{\"location\":"
" \"San"
" Francisc"
"o,"
" CA\"}"
```

Concatenated in order, they give `{"location": "San Francisco, CA"}`. Accumulate the strings and parse once `content_block_stop` arrives, or let the SDK's streaming helpers handle it. The final `tool_use.input` is always an object.